A school-scheduling product matches its own logs to Claude Managed Agents activity by comparing timestamps. OpenTelemetry can do the linking instead. With the Anthropic Python SDK, set up SDK tracing in the application, then call the SDK inside one of your own spans. Here `client` is an Anthropic client and `session` is an existing session:

```python
from opentelemetry import trace

tracer = trace.get_tracer("scheduler")

with tracer.start_as_current_span("fix_timetable"):
    client.beta.sessions.events.send(
        session.id,
        events=[
            {
                "type": "user.message",
                "content": [{"type": "text", "text": "Find the room conflicts"}],
            },
        ],
    )
```

The `fix_timetable` span contains the SDK span, which contains the API span. API spans arrive through a telemetry destination, the OTLP endpoint registered for your organization. Send all of these spans to the same observability platform so that it can show them as one trace. If the sampled flag in the request's `traceparent` header is off, the API emits no span for that request.